**Code review: adding a non-author rule to a Claude Approvals policy**

Claude Approvals checks GitHub pull requests against a policy file. This repository's policy has an override whose `if` reads a classifier's answer to a question about the pull request. The change under review adds one rule to the root file, `.claude/approvals.yml`:

```yaml
  - purpose: "A change takes one person who isn't an author."
    paths: ["**"]
    nested: inherit
    verdict:
      claude: comments
      seats: [{ count: 1, from: [humans, "!pr/authors"] }]
    advisory: [claude/code_review]
```

**Author:** Do we need this? Approvals takes the policy files and our classifier definitions from the default branch.

**Reviewer:** It does, but text written by a pull request's author can still steer what a classifier answers. A steered answer can lower what the pull request needs wherever a rule's `if`, an override's `if`, or a `reuse` condition reads it. The new rule has no `if` or `override`, so no answer changes it. Keep it that way.

**Author:** Is the policy file itself safe from edits?

**Reviewer:** Only as far as our GitHub permissions make it so. It's a file in the repository, and whoever can merge into the default branch can change it. It counts as a protected file, so a pull request that edits it can need someone with write access. That someone can be the author, though, and a machine user, meaning an account run by a script or agent, qualifies as a person. A machine user can fill the `humans` seat too, so exclude our CI login in the form `"!acme-ci"`.

**Reviewer:** One more item before merging. If we have an organization policy, a repository rule can replace its rules, even stricter ones. Confirm first that the organization rules we want to keep have `nested: inherit`.